**Total beginner with Claude here, working in C#. Do I clone something from GitHub or pull a package? I'd like to try Managed Agents.**

The Anthropic C# SDK ships as a NuGet package, so you get it the way you get other .NET libraries. Its code is public in the `anthropic-sdk-csharp` repository at `https://github.com/anthropics/anthropic-sdk-csharp`, which is useful when you want to read a class or check a method signature.

Managed Agents support in the C# SDK is beta. The classes for it are the `BetaManagedAgents*` types, meaning every type whose name opens with `BetaManagedAgents`. Searching the repository for that prefix is a quick way to see which classes the feature offers.